To show how email is performing, the weekly growth brief in Anthropic's Small Business plugin reads campaign analytics, attributed revenue and audience growth without drafting or sending any email. The attributed revenue stays labeled as the email channel's claim and sits next to the platform and CRM figures instead of being added into a single number. The read-only connector providing this data to the `marketing-monday` skill is Mailchimp, and calling its `get_capabilities` requires passing `user_request` along with a `category`.